**Prohibitions versus descriptions when steering Claude's format**

*My prompts are mostly lists of bans. For a newsletter generator I've got "Do not use markdown in your response." A colleague says that's the weaker way to phrase it. What would be stronger?*

Your colleague is right. With current Claude models, including Claude 4.6 and later models and Claude Haiku 4.5, an effective way to steer formatting is to say what you want Claude to do instead of what it should avoid. Describe the shape of the newsletter text.

Replace this:

```text
Do not use markdown in your response
```

With this:

```text
Your response should be composed of smoothly flowing prose paragraphs.
```

The first version only rules something out, while the second names the format you're after. Try rewriting your other formatting bans in the same way.